A craft brewer expanding into Europe discovers a rival whose name means the same thing as his in another language, though the two words look nothing alike. He asks whether that can really matter. According to the `/ip-legal:clearance` trademark skill in Anthropic's claude-for-legal repository, it can: the EU's foreign-equivalents doctrine treats a translation of a mark as the same mark for confusion purposes. The skill also says that phonetic equivalence across scripts is a recognized conflict basis, so a name written in Cyrillic or Arabic that sounds like his may also be a problem. When non-English-speaking jurisdictions are in scope, the skill therefore has Claude check translations and transliterations as well as English spellings. The result is a list of flags for a registered trademark attorney, since the skill never concludes a mark is clear.